Someone left an `env_...` value in the configuration of a solar installer's quoting tool, and nobody remembers what it points to. The new maintainer wants to look that one up and also see what other setups exist.

The value is the ID of an environment in Claude Managed Agents, the configuration that sessions name when they are created. The Claude PHP SDK offers two read calls for environments, both under the `beta` namespace:

```php
$env = $client->beta->environments->retrieve($environment->id);
$environments = $client->beta->environments->list();
```

`retrieve()` takes a single environment ID, so the maintainer passes the string found in the configuration and gets that one environment back. `list()` is called with empty parentheses and lists environments, which answers the broader question without any ID being known in advance.